**Getting a fresh sandbox after the 30 days run out**

A project picked up again more than 30 days after its sandbox was created can't go back to that sandbox. The Claude API code execution tool doesn't restore expired containers, so pointing a request at the old ID produces an error. A new container is obtained by retrying the request after removing one thing from it: the top-level `container` parameter.